An engineer leaves a machine-learning company for a competitor, and the head of legal hears that notes on the model architecture went with him. She needs to know which facts to collect first. The infringement-triage skill in the ip-legal plugin of Anthropic's claude-for-legal repository has a former-employee fact pattern in its trade secret mode, and one of its examples matches her problem:

```
/ip-legal:infringement-triage "former engineer took notes on our model architecture to a competitor — possible trade secret?"
```

For this pattern the skill has Claude examine the new employer, overlapping work, departure timing, documents taken (and whether they were returned), access logs, recruiting channels, and assignment and invention-assignment agreements. These items feed the misappropriation analysis, which concerns acquisition by improper means or disclosure or use in breach of duty. The output is a list of flags, and an attorney decides what they amount to.